**Inputs and state for a Zoom Video SDK session in Vue 3**

To join a Zoom Video SDK session, a Vue 3 component in the Zoom plugin's framework-integrations guide receives three string props through `defineProps`: `topic`, `signature` and `userName`. Its reactive state covers the client, the media stream, an `isJoined` flag, the video container element and the participants list, each held in a `ref()`.

```typescript
import ZoomVideo, { VideoClient, Stream, VideoQuality } from '@zoom/videosdk';

const props = defineProps<{
  topic: string;
  signature: string;
  userName: string;
}>();

const client = ref<typeof VideoClient | null>(null);
const stream = ref<typeof Stream | null>(null);
const isJoined = ref(false);
const videoContainer = ref<HTMLDivElement | null>(null);
const participants = ref<any[]>([]);
```

This code sits in a `<script setup lang="ts">` block, following the Composition API, in the file `components/VideoSession.vue`.